**Update Slack Workspace (Claude Tag API, beta)**

```
POST /v1/organizations/claude_tag/slack_workspaces/{id}
```

Update Slack Workspace changes the Claude Tag settings stored on a Slack workspace. It works as a partial update: any setting missing from the request keeps its current value. A setting sent as null is cleared, and the workspace then inherits it. When even one value is refused, the API stores none of the settings in that request.